The enterprise-search plugin, one of Anthropic's Claude plugins in anthropics/knowledge-work-plugins, is described as finding anything across email, chat, docs and wikis. A single query runs across all of a company's tools. Six connectors, the links between Claude and external services, are listed for it: Slack, Notion, Guru, Jira, Asana and Microsoft 365.